A computational biologist plans to look for cell types using single-cell RNA sequencing (scRNA-seq) alone. She worries that she'll have no independent sign that those types are real until late in the project.

For this, the risk assessment skill in Anthropic's Bio-Research plugin offers the strategy "Add Complementary Approaches". It asks whether a parallel approach can be added that de-risks the main assumption. The existing method stays, and a second one runs beside it.

The skill's example, taken from a lecture, adds spatial transcriptomics to scRNA-seq. According to the skill, this provides biogeographic context and validates cell type existence earlier. In its worked example on enteroendocrine cells, adding spatial transcriptomics provides an earlier validation checkpoint at 16 months, in a project whose riskiest assumptions were due to read out at 24 and 30 months.